A backend developer at a game studio is designing a database table to store which roles can use each Claude connector, and needs to know the columns. List Connector RBAC Roles, in the beta Connectors API, returns `data`, an array of `BetaConnectorRBACRole` objects with five fields: `type` (always `connector_rbac_role`), `connector_id` (prefix `mcpsrv_`), `rbac_role_id` (prefix `rbac_role_`, matching what the RBAC Roles endpoints list), `permission` (the level of access) and `granted_via` (where the grant exists, or null).

```json
{
  "connector_id": "connector_id",
  "granted_via": "all_connectors",
  "permission": "allow",
  "rbac_role_id": "rbac_role_id",
  "type": "connector_rbac_role"
}
```

The path is `GET /v1/organizations/connectors/{connector_id}/rbac_roles`, sent with `anthropic-beta: ce-connectors-2026-09-16`. Only Claude Enterprise organizations can call it, not Claude Console organizations or those with HIPAA readiness enabled.